**Stopping a model from second-guessing its plan**

Going back and forth between two designs burns thinking tokens and delays the reply. A prompt can head this off by telling the model to pick one approach and commit, to reopen a decision only when new information directly contradicts its reasoning, and to remember that it can course-correct later if the approach fails. The alternative lever is a lower `effort` setting, which trims thinking and token usage overall. Either remedy addresses the extensive thinking that Claude Opus 4.6 sometimes shows.